Fifteen minutes of questions with the business owner is the fallback method for creating a hiring rubric, used only when there is no job post. When a post exists, its stated requirements, responsibilities and preferences can be extracted and shown to the owner to correct. Better still is a rubric that `job-post-builder` already produced alongside the post and the structured interview guide, since that one is already agreed. This order of preference belongs to the hiring-screener skill in the Small Business plugin from Anthropic.